**Q: Research IT here. What security controls in Claude Science should we look at before a pilot?**

Three controls, according to Anthropic's Claude Science adoption roadmap, which says Research IT will want to review them during the foundation phase, the first of the three rollout phases.

The first is the OS-level sandbox. The second is the network egress allowlist, which is deny-by-default, so outbound destinations are blocked unless they are on the list. The third is the human-approval broker, which gates code execution, file access and remote compute. Claude Science runs locally as a daemon, and the roadmap's foundation actions include an IT and data-governance review of the local install, the sandbox and the network allowlist.